**What changes in outreach and prospecting when the Common Room plugin knows my company?**

Each gets one specific use, according to the Common Room plugin's my-company-context.md reference in Anthropic's knowledge-work-plugins repository. When composing outreach, company context goes into what the file calls the value bridge: the pitch is grounded in the user's specific product and positioning. In prospecting, the criteria of the user's ideal customer profile (ICP) serve as default filter suggestions. That second use has a condition, since the ICP criteria are offered when the user doesn't specify criteria of their own.